Keeping a prompt away from the model requires a control that acts before inference starts. An after-the-fact tool is too late for that, which rules out the Compliance API. A Claude Enterprise organization needs an inline check, in which Anthropic holds the governed request until the organization's AI security server allows or denies it. That check is Inference hooks, and data loss prevention, where a DLP scanner evaluates the transcript, is its most common deployment.